An indie studio writes dialogue for its role-playing game's characters with Claude. It has finished moving from a direct Anthropic organization to Claude Platform on AWS, and the lead programmer is marking up the team handbook, unsure how many chapters are now wrong.

Mostly two chapters need rewriting. On Claude Platform on AWS, which Anthropic operates and customers reach through their AWS account, the differences from the old organization cluster in billing and authentication, and AWS handles both. The payments chapter should now describe AWS Marketplace, and the access chapter should describe AWS credentials, API keys from the AWS Console, and membership in AWS IAM.

Chapters on everyday API calls can largely stand, since that usage works as on the first-party Claude API. The exception is the documented feature limitations: some features differ or are unsupported, so the programmer should check those against what the dialogue pipeline uses.